**Fetcher agent: tools and output**

The fetcher is the web-reading agent in the Claude Managed Agents (beta) design that divides work among a lead, a fetcher and a writer. It holds only `web_fetch` and `web_search`, each with `allowed_domains`, and returns short results in a format that its system prompt requests. Some of what it reads can still leave, through sites on its `web_fetch` list or through its search queries. A Python tool list for it:

```python
tools = [
    {
        "type": "agent_toolset_20260401",
        "default_config": {"enabled": False},
        "configs": [
            {
                "name": "web_fetch",
                "enabled": True,
                "allowed_domains": ["help.example.com"],
            },
            {
                "name": "web_search",
                "enabled": True,
                "allowed_domains": ["help.example.com"],
            },
        ],
    },
]
```